# Comparing the Lower Tiers of the custom-connector Access Ladder

The `custom-connector` skill in Anthropic's Claude for Manufacturing plugin ranks seven ways to reach a plant system and stops at the highest that works. The four lowest tiers differ in what the skill requires of Claude and in how each fails.

| Tier | Method | What the skill requires | Weakness named |
|---|---|---|---|
| 4 | Read-only database view | Decline direct production access and supply a draft view | Schema drift |
| 5 | Zapier bridge | A Zap specification | Task limits |
| 6 | Screen automation | The customer's explicit, informed acceptance before building | Fragility |
| 7 | Scheduled export | An export specification ending with failure, detection and owner | Silent staleness |

At Tier 4, a request to "just query the production database" is declined with the outage risk named. The same reply contains a read-only `CREATE VIEW` draft, limited to the entities scoped in Step 2 and shown as a SQL block that the DBA can read in place. A file on disk alone does not satisfy this.

Tier 6 is recommended against by default, which the skill distinguishes from being merely discouraged.

A Tier 7 export fails silently: the folder simply stops getting newer. The freshness check in the `data-consolidate` skill detects that, which is why the check is mandatory. The specification also names the export's owner as a role, such as "the IT person who schedules the report."

Whatever the tier, Step 12 has Claude describe the failures while the customer is still paying attention. Besides schema drift and task limits, the list covers token expiry and its renewal path, vendor API changes that arrive without warning, and rate limits. The skill's stated principle is that "A connector that fails silently is worse than no connector."